**A colleague told me that screen sharing and virtual backgrounds in Zoom's Video SDK UI Toolkit are paid-plan features. True?**

No, neither requires a paid plan. In the Zoom Video SDK UI Toolkit, whose components are toggled through the `featuresOptions` config object, `share` provides screen sharing. Virtual background appears in two components: `preview` (pre-session device selection and virtual background) and `settings` (device config, virtual background, stats). None of the three needs a paid plan. The same holds for `video` (layout for sending and receiving video), `audio` (audio button and controls), `chat` (in-session chat), `users` (participant list), `viewMode` (grid/speaker view options) and `leave` (leave/end session button). Only `recording`, `phone` and `caption` are marked as paid.